While writing the on-call runbook for a concert ticketing service, a platform engineer finds three blank headings: tightening the setup, replacing secrets, and reacting to a compromise. The service exposes its seat-map MCP server through an MCP tunnel on Claude Platform, deployed with the Anthropic Helm chart.

Anthropic's security guidance for MCP tunnels matches those headings. It covers hardening, credential rotation and breach response, at https://platform.claude.com/docs/en/agents-and-tools/mcp-tunnels/security.

One rotation detail belongs in the runbook right away. With programmatic access, where the chart authenticates through Workload Identity Federation, the engineer increments `tunnel.tokenVersion` in `values.yaml` and runs `helm upgrade` with `--set setup.force=true`. Without it, clicking **Rotate token** in the Claude Console invalidates the current token immediately. Any pod that restarts with the old token cannot reconnect until the `mcp-tunnel-token` Secret is updated and the rollout completes. MCP tunnels are in research preview, and access must be requested.